**Q: How soon after a trial ends does Anthropic's clinical-trial-protocol skill expect the main paper to come out?**

The target for the primary manuscript is within 12 months of study completion. That figure comes from Section 10.11, Publication and Data Sharing Policy, which the clinical-trial-protocol skill in the anthropics/healthcare repository tells Claude to write into its preliminary protocols.

The publication timeline has two other parts. Results are presented at scientific meetings, either orally or as posters. Secondary manuscripts cover exploratory analyses and subgroup analyses. The 12-month target is stated for the primary manuscript; the skill attaches no deadline to the presentations or the secondary manuscripts.